Orion's plugin for Claude for Financial Advisors, Anthropic's offering for advisory teams, brings a firm's portfolio data and CRM (customer relationship management) data into three tasks, according to Orion: meeting prep, follow-up drafts and pipeline review. Orion said all of this happens "within the firm's existing permissions and controls," and that the technology handles more of the preparation in the background.